After a search for community skills returns fewer results than she expected, a legal operations manager wants to know which collections were actually checked. In the Legal Builder Hub plugin from Anthropic's claude-for-legal repository, the registry-browser skill searches only watched registries, the skill collections on the plugin's watchlist. It reads that list from one file:

```
~/.claude/plugins/config/claude-for-legal/legal-builder-hub/CLAUDE.md
```

Loading this file is the first thing the skill tells Claude to do, before any registry is searched. The file holds the plugin's configuration and survives plugin updates. To learn where her results came from, the manager can open it and read the watched registries listed there.